**Who do I contact at Anthropic to escalate an MCP connector submission to the Connectors Directory?**

Email `mcp-review@anthropic.com`. That is the address for escalations about a connector you submitted to Claude's Connectors Directory.

Before writing, it helps to check the developer portal at claude.ai/directory/manage, since your submission's status and any reviewer feedback are displayed there. Some submissions get a review from a person in addition to the automatic policy compliance scan, and those review times change with queue volume. If the connector is already approved but not listed, the next step is selecting **Publish** on its portal page; a listing using **Multiple URLs** or **URL pattern** must have the **Verified** label before it can be published.